A prompt that silences an agent between tool calls can only save time if the model was writing that text in the first place. Opus 5.5 at medium effort produced about as much output either way in the Claude Cookbook's latency eval of November 2, 2026: 856 output tokens per task at baseline and 836 with the added prompt. As a result, p50 (median) latency stayed near six seconds (6.2s versus 6.0s) and p90 (90th percentile) near twelve (11.8s versus 12.0s), with no significant difference. The cookbook calls this Claude API system prompt setting "no commentary".